A Go service at a solar-panel quoting company provisions a workspace per region, and its developer would like each one linked to the firm's Amazon S3 bucket from the moment it exists.

The Admin API's Create Workspace request accepts the same `inference_data_privacy` settings as an attach request for customer-owned storage, part of the Enterprise Frontier Safeguards (EFS) beta:

```json
{
  "safeguards_storage": {
    "type": "external",
    "external_storage_id": "estrg_01SDCCSbTxrXDpWc1phhtcfK"
  },
  "human_review": {"type": "disabled"}
}
```

In Go and C# the field is named `InferenceDataPrivacy`, and in Java and PHP it is `inferenceDataPrivacy`. The new workspace uses EFS even if the organization has Legacy Zero Data Retention.

Creating it this way doesn't remove the delay, because the attach still takes time to take effect. Send only test requests with no sensitive data until 10 minutes after new objects arrive under `slab/` or `safeguards-data/slab/`, or ask the account team if other workspaces share the bucket.